**Checking that the list of routines matches reality in the On-Call Kit**

A written list of a channel's standing work is useful only while it agrees with what is really installed. The On-Call Kit (anthropics/oncall-kit) tests that agreement once a week, through a drift check in the weekly handoff. What the check compares against the installed routines is the page that lets people see at a glance which routines a channel has set up. That page is the routine registry canvas, described in `templates/routines.md`.